One `retrieve()` call is the price of discarding each unrelated session that reaches a Claude Managed Agents webhook endpoint in a shared Anthropic workspace. Some of those sessions cannot even be read, because they were created under a different API key in that workspace, so the handler should be ready to catch a 404 or 403 from `sessions.retrieve`. To avoid the wasted calls in production, the Slack quickstart in Anthropic's claude-quickstarts repository recommends a dedicated Anthropic workspace that holds only this agent's sessions.